**I had a long thread going with Claude, then someone invited a guest to the Slack channel. The thread keeps its full access since it started earlier, right?**

It doesn't. Under **Channel only**, a value of Claude Tag's **How should Claude work in channels with guests** setting, a conversation already underway when the first guest joined loses its full access. As soon as a workspace member posts the next message in that thread, the conversation starts over with channel-only access, the reduced access without workspace or organization bundles, connections, repositories, and instructions.

If the guest writes in the thread before any member does, they get the notice used under **Restrict**, which says Claude doesn't respond in channels that include guests. This applies where the **New** Claude Tag version answers.